# How to Supply Claude with Information and Manage It Over Time

Anthropic's Claude Platform has separate features for bringing information to Claude, fitting it into context and retaining it. The steps below match each need to a feature.

1. **Upload documents that will be reused.** Files lets you upload documents and reference them across conversations.
2. **Add current information.** Web search and fetch bring up-to-date data from the web into Claude.
3. **Connect your own tools and data.** The Model Context Protocol (MCP), which Anthropic calls the open standard for AI integrations, links Claude to them.
4. **Teach your way of working.** Skills convey expertise, procedures and best practices. You can choose pre-built skills or customize them.
5. **Tie answers to evidence.** Citations ground Claude's responses in source documents.
6. **Plan for the size of the context window.** The platform supports up to 1 million tokens of context. When a task approaches token limits, compaction automatically summarizes the older context. Context editing works differently: it automatically clears tool calls and their results.
7. **Carry knowledge between sessions.** Memory stores let agents remember across sessions, and the memory files are kept on your infrastructure.

Two features in this list reach beyond a single exchange and are easy to confuse. Files concerns documents that you upload and refer to across conversations, while memory stores concern what an agent remembers from one session to the next.